**The `(step, call ID)` task key in the Managed Agents tool loop (Python)**

`(step, call_id)` is the key of the `tasks` dict in the Claude Managed Agents reference loop, where `step` is `confirm` (ask the user) or `run` (execute the tool). A processed `allow` for a custom tool changes the step, so the old key vanishes. Here `steps` holds the keys that are wanted now:

```python
for key in tasks.keys() - steps.keys():
    tasks.pop(key).cancel()
```

The `confirm` task is cancelled and a `run` task is created under the new key. Confirmations are stored through `states.setdefault`, so the first processed one decides. Requirements: beta sessions API, Python 3.11+, `anthropic` 2.19.0+.